`ClaudeLanguageModel`, `ClaudeModel`, `AuthMode`, `ClaudeServerTool`, and `ClaudeServerToolActivity` are examples of the public types in Claude for Foundation Models, a Swift package in beta. They configure, and report on, the package's central piece: the provider conformance that lets Apple's Foundation Models framework use Claude. The public surface ends there, because the package is not a general-purpose Messages API client. The Client SDKs offer direct Messages API access in another language.